**Q: We're comparing models for an education product. What did Dolly say about Claude's feedback quality, and did it test alternatives?**

Dolly CTO Owen Morgan addressed both points in Anthropic's Dolly case study, which names no specific Claude version. On feedback, he said: "Claude consistently delivers the kind of clear, constructive feedback that teachers would write themselves." He described it as encouraging, academically appropriate and focused on helping students improve. On alternatives, he said that "Claude's accuracy in generating structured outputs surpassed that of other models in our evaluations." Structured outputs mattered because Dolly's platform for UK teachers has to format feedback consistently and extract key information from student work. The comparison comes from Dolly's own evaluations.